**What is `keep-names.sh`, and where do I run it?**

*Question:* The new self-hosted Claude Managed Agents archive has `compose/keep-names.sh`. Purpose? Working directory?

*Answer:* It records your existing database and volume names in `.env`, which lets the upgraded Docker Compose stack find your data. Run it from the old Compose directory, the one holding `docker-compose.yml`, with the old stack running. It comes after extraction and before the settings are copied:

```bash
releases="<directory>"
tar -xzf "$releases/<archive>.tar.gz" -C "$releases" &&
sh "$releases/<archive>/compose/keep-names.sh" && cp .env compose.config.yaml "$releases/<archive>/compose/"
```

`<directory>` is the full path of the permanent directory holding the new archive, and `<archive>` is the archive's file name without `.tar.gz`. Should any command fail, resolve the error before editing the new files.